Before writing any UI code, a developer at a boat rental marketplace wants the exact shape of a tool that lets her long-running Claude Fable 5 agent show owners a drafted listing mid-task. This definition does the job:

```json
{
  "name": "send_to_user",
  "description": "Display a message directly to the user. Use this for progress updates, partial results, or content the user must see exactly as written before the task finishes.",
  "input_schema": {
    "type": "object",
    "properties": {
      "message": {
        "type": "string",
        "description": "The content to display to the user."
      }
    },
    "required": ["message"]
  }
}
```

The `input_schema` is an object with a single property, the string `message`, and that property appears in `required`. Her app renders `message` for the owner and returns a simple acknowledgement as the tool result.

Shipping the definition alone will disappoint her. Claude Fable 5 rarely calls this tool unless the system prompt instructs it to, so she adds a line telling it to call `send_to_user` between tool calls when the user must read something verbatim.